tfcompat, the breaking-change check of the Anthropic Terraform provider, reports its result through one of three exit codes. Code 0 means the change is compatible. Code 1 means the tool found a breaking change or a path it could not test. Code 2 means the tool could not run. The check is located in `tools/tfcompat/` of the anthropics/terraform-provider-anthropic repository.